Among the common patterns for the Claude API's bash tool are three development tasks. Claude asks for each command, and the developer's application executes it in a persistent bash session:

```bash
# Run tests
pytest && coverage report

# Build a project
npm install && npm run build

# Git operations
git status && git add . && git commit -m "message"
```

Git has a second role beyond ordinary commits. In long-running agent workflows, it can act as a checkpoint-and-recovery mechanism for the agent's work.